`setup/create-agent.ts` in the Chat SDK × Claude Managed Agents quickstart turns bash off:

```ts
configs: [{ name: "bash", enabled: false }]
```

The agent works with web search, web fetch and the file tools instead. It reads arbitrary, untrusted pages, and a prompt-injected page combined with an auto-approved shell and open egress forms an exfiltration path that the chat UI has no approval surface to gate. The quickstart's `skill.md` advises re-enabling bash only where a human can approve tool calls, meaning `permission_policy: { type: "always_ask" }` together with a client that answers `user.tool_confirmation`.